A game studio uses Claude to write character dialogue across several workspaces. It already has an encryption key in AWS that it would like to reuse, and it wants only certain workspaces able to use that key. Claude's customer-managed encryption keys (CMEK) with AWS KMS support both wishes.

To use a key that already exists in AWS KMS, the studio replaces that key's policy, the document that gives Anthropic's IAM role access to the key. To limit the key to specific workspaces, the studio lists their compartment IDs.

A further rule applies when the key is already in service. Replacing the policy on a key that already protects Claude data calls for adding one more statement to the policy.